Structural simulations at a bridge engineering consultancy usually need twenty minutes. The developer of the firm's Claude assistant runs them as async tools and wants smaller requests, so having the server remember the conversation looks attractive.

Message threads on the Messages API (beta header `message-threads-2026-08-12`) do that, but only briefly: a thread expires 5 minutes after its last request, and each response the API stores restarts that clock. If the conversation is idle during a twenty-minute job, the job outlives the thread. The request delivering the late result, the call's output sent on a later turn, then returns a 404 with `thread_not_found`, and the code has to replay the full conversation from its own copy anyway.

The deciding question is how often that happens. When most late results would hit the 404, as they would here, omit the `thread` field and send the full conversation on each request.